An admin panel for an online-course marketplace shows a green "recorded" badge on any Access Transparency event that arrives from the Activity Feed with a log position. The developer treats the number as confirmation.

That number, `transparency_log_leaf_index`, only says where to look in the transparency log (beta, for eligible Access Transparency customers). It proves nothing alone. Before showing the badge, the panel should pass the index to the Compliance API's `GET /v1/compliance/transparency_log/inclusion?leaf_index={index}` and verify the returned inclusion proof against the event bytes from the feed.

For a served index, a `404` is transient until a covering checkpoint, the log's signed commitment to its entries, is published, so the panel retries shortly. Escalation is warranted when the proof remains unavailable long after that checkpoint should have appeared.